**Q: I figured my Admin API key covers everything under `/v1/organizations`, so I was planning to use it to archive an old service account. That works, right?**

No. The Claude API's Archive Service Account endpoint, `POST /v1/organizations/service_accounts/{service_account_id}/archive`, does not accept Admin API keys. It requires an OAuth access token that carries the `org:admin` scope.

You can get such a token in two ways. One is to log in with that scope:

```bash
ant auth login --scope org:admin
```

The other is to obtain the token from a workload identity federation (WIF) rule. Whichever route you take, send the resulting token as the bearer value in the `Authorization` header of the archive request, in place of the Admin API key you had planned to use.